Handed a senior partner's scribbled notes, a trainee solicitor finds a bare case number, a string of letters and digits that looks like a European identifier, and a one-line description of a ruling with no reference at all. He has to turn these into readable judgments.

The Legal Data Hunter plugin for Claude offers three capabilities that match those scraps. It resolves loose citations, and the formats it names are ECLI, CELEX and case numbers, which suits the first two notes. For the ruling known only by description, it searches with hybrid semantic + keyword filters, combining matching by meaning with matching on specific words. Once a document is identified, it fetches the full text. The plugin's tool list includes `resolve_reference`, `search` and `get_document`.